**Missing `--add-dir` folders and the Bash sandbox**

`--add-dir` folders that don't exist yet got new treatment in Claude Code 2.1.326 (November 16, 2026). On Linux and WSL, the Bash sandbox was changed to create some of these missing folders before each sandboxed command. The side effect is that commands meant to create those same folders can fail, skip, or land inside them.